**How Claude writes the sources note in the month-end-prep skill**

These steps describe how the month-end-prep skill in Anthropic's Small Business plugin has Claude record the inputs of a month-end close in the close packet, the document that presents the finished close.

1. **Gather what can be read.** Inputs may come from connectors or from files. The path built on CSV exports and uploaded statements still yields a full close alongside the connector sources, so a business without connected tools can still complete the month.

2. **Identify the ledger by name.** The ledger is the accounting system that holds the books, such as Xero or QuickBooks. If two ledgers are connected, Claude asks which holds the books being closed and names that one as the source of record.

3. **List the parts of the register.** When the ledger's register was assembled from parts, the note says which parts. For Xero, these might be bills, invoices and bank transactions.

4. **Write the "Reconciled:" line.** It lists the systems used, with roles such as ledger, settlements or cards.

5. **Write the "Not available:" line.** It names any missing source, gives the reason, and says that the source's activity is not included in the close.

The skill's own example shows the result:

```
Reconciled: Xero (ledger: bills, invoices, and bank transactions), Shopify
(settlements), PayPal, Ramp (cards).
Not available: Stripe — auth expired Jul 24. Stripe activity is not included
in this close.
```